**Classifier blocks in non-interactive Claude Code runs**

In a terminal, repeated classifier blocks under auto mode pause Claude Code. A non-interactive run behaves differently: each block refuses only the single action involved, Claude keeps going, and an accumulation of blocks doesn't bring the same pause. Since the behavior differs, check how the thresholds work for these runs before depending on it. Auto mode, which runs commands without per-command approval, is enabled for `claude -p` by adding `--permission-mode auto`.